**A pairing session on error handling**

Two developers were reviewing a service built on Claude Managed Agents with async tools, a beta feature under the header `managed-agents-2026-04-01`. In such a session, the agent's scripts make its tool calls.

"My handler treats each `session.error` as a stop and keeps the scripts on the open list," said the newer one.

Her colleague explained that some errors aren't stops, because the server ends the thread's scripts and closes their calls. He gave three examples: a turn ended by an Anthropic safety check, a thread that isn't allowed to run or to use its model, and a subagent's thread whose image, document, URL, or file the Messages API can't accept. The last two are `exhausted` errors, meaning `session.error` events with a `retry_status` of type `exhausted`.

"So a safety check isn't like a refusal?"

"No. A refusal is a stop, and scripts stay open. After the safety check's `session.error`, they're ended."

She asked whether anything about the model ends scripts. He separated two cases. If the thread isn't allowed to use its model, or to run at all, the error isn't a stop and the scripts end. On the primary thread, `model_request_failed_error` is different: both of its listed causes are `exhausted` errors from a model request, which makes them stops.

"How do I see the closed calls?"

He told her to look for results with `is_error` set to `true`: `user.custom_tool_result` for custom tools, `agent.mcp_tool_result` for MCP tools, and `agent.tool_result` for built-in tools. He added that in a self-hosted sandbox a worker can still run a closed call, so closing doesn't reliably prevent an action there.